**Q: Once Claude Code has patched a bug, what can it do about testing and getting the fix into review?**

Both steps are covered in Anthropic's October 2025 article "Fix software bugs faster with Claude." It says Claude Code, the command line tool for agentic coding, generates and runs tests to verify that the bug is resolved and that surrounding behavior remains stable, using prompts like "Write a test that reproduces this bug." After the tests pass, the article suggests:

```
> Commit these changes and open a PR
```

According to Anthropic, Claude Code then generates descriptive commit messages, writes clear pull request (PR) descriptions, and links the changes and tests.